**Got `HTTPS://MCP.EXAMPLE.COM` as an MCP server's resource URI. Reject it as non-canonical?**

Accept it. The canonical URI of an MCP server, meaning the identifier that clients send in the OAuth `resource` parameter, does use lowercase scheme and host components, as in `https://mcp.example.com`. Even so, the MCP authorization specification (2026-07-28) says implementations SHOULD accept uppercase scheme and host components for robustness and interoperability. The leniency is stated for those two components of the server URI. Keep it separate from the check of the `iss` issuer parameter in authorization responses, where MCP clients MUST NOT apply scheme or host case folding before comparing.